A Ruby chat service that runs many conversations, on a provider lacking server-side refusal fallback, has one object to keep for each of them. The Anthropic Ruby SDK retries refusals there through `Anthropic::BetaRefusalFallbackMiddleware`, and every `client.beta.messages` call must include its conversation's object under `request_options: {fallback_state: ...}`. That object is made once per conversation with `Anthropic::BetaFallbackState.new`.

```ruby
# one state per conversation id
states = Hash.new { |h, id| h[id] = Anthropic::BetaFallbackState.new }

client.beta.messages.create(
  model: model_id,
  max_tokens: 16000,
  messages: messages,
  request_options: {fallback_state: states[conversation_id]}
)
```